To see which invites an organization has, a program can ask the Claude API for the list. The request is an HTTP GET sent to the path `/v1/organizations/invites` on the host `api.anthropic.com`, which gives the address `https://api.anthropic.com/v1/organizations/invites`. The invites come back in pages, inside an array called `data`. This operation is named List Invites.